**Borrowing an open-source skill without copying it in**

Skills published on GitHub, including those in Anthropic's `anthropics/skills` repository, can be given to a Claude API agent without adding their files to your project. With `ant` CLI 1.30.0 or later, write the skill reference as `https://github.com/<owner>/<repo>/tree/<branch>/<dir>`, and `ant apply` fetches and uploads the directory. Set `GITHUB_TOKEN` when the repository is private. Although the URL names a branch, the skill stays on the commit that was resolved. Moving to newer contents takes an explicit flag:

```bash
ant apply --upgrade
```